`start.sh` is the host-side launcher in the openshell-policy reference of Anthropic's claude-quickstarts repository, found at `managed-agents/self-hosted-sandboxes/openshell-policy`. An operator runs it through a make target:

```sh
make dispatcher
```

The script reuses the neighbouring `../openshell` demo, which runs each Claude Managed Agents session's tools in an NVIDIA OpenShell sandbox. It starts that demo's poller and its `on-work.sh` script, with `ON_WORK_HOOK=dispatcher/hook.sh` set so that the policy checks in the hook run.